# Decision guide: which Telemetry Destinations type or endpoint fits the job

In the Claude API's beta Telemetry Destinations endpoints, a destination is an OpenTelemetry destination registered for an organization. Trace settings and workspace coverage are handled through different types and paths, and the cases below match each need to the right one.

**You want to know how a destination is set up for traces.** The type to look at is `BetaTelemetryDestinationTraces`, an object that holds the destination's settings for the traces it receives.

**You are creating or updating a destination and must state its coverage.** Use `BetaTelemetryDestinationWorkspacesParams`, the request-side description of which workspaces in the organization the destination covers. Choose one of its three forms: `BetaTelemetryDestinationWorkspacesAllParams`, `BetaTelemetryDestinationWorkspacesIncludeParams` or `BetaTelemetryDestinationWorkspacesExcludeParams`.

**One workspace should come off an `include` or `exclude` destination's workspace list.** A DELETE on the workspace's own path removes that single entry:

```
DELETE /v1/organizations/telemetry_destinations/{destination_id}/workspaces/{workspace_id}
```

**Most of the list is changing.** An update to the destination can replace the whole list, which is the alternative to adding or removing workspaces one at a time. The new list can hold no more than 1,000 workspaces.

```
POST /v1/organizations/telemetry_destinations/{destination_id}
```

**You retrieved a destination and cannot find its workspace list.** That is expected, because the destination object does not contain the list of an `include` or `exclude` destination. List the destination's workspaces to read it.